**I've never used Claude with a CRM before and I'm honestly not sure how to phrase things. What sort of requests is the Pipedrive connector meant to handle?**

Plain sentences about ordinary sales work. The Pipedrive connector's listing in the Claude marketplace gives five example prompts. One filters the pipeline: "Show me all open deals over €10,000 that haven't been updated in the last two weeks". Another advances a deal: "Move the Acme deal to the Proposal Sent stage and schedule a follow up for Friday". The remaining three ask Claude to create a follow-up activity for next Monday and add the day's meeting notes to a deal, to find all contacts at a company and show recent interactions with them, and to create a new contact linked to an organisation that already exists in Pipedrive.